**`compaction.instructions`**

`instructions` is an optional string inside the `compaction` parameter of the Claude API's beta Messages endpoint, the parameter that asks for the conversation to be summarized. It replaces the server's default summarization prompt for that request. The maximum length is 16384 characters, and an empty or whitespace-only value counts as absent.

```json
{
  "compaction": {
    "type": "summarize",
    "instructions": "Summarize decisions made and open questions."
  }
}
```